**Q: I have a lead compound and want to compare close relatives of it. Can Claude with ChEMBL help with that kind of tuning work?**

Yes. The ChEMBL connector in Claude supports compound optimization and structure-activity relationship (SAR) analysis, which means improving a lead's properties by studying how structure relates to activity. These prompts show the pattern:

- "Find structural analogs of imatinib with similarity > 85% and compare their target selectivity profiles"
- "What are the ADMET properties for aspirin? Does it pass Lipinski's Rule of Five?"
- "Show me compounds similar to this SMILES structure: CC(=O)Oc1ccccc1C(=O)O, and compare their bioactivity against cyclooxygenase"

You can identify the lead by name, as in the first two prompts, or by SMILES, a text form of its chemical structure, as in the third.